Users of a home-renovation planner are tired of repeating their room sizes and paint choices each visit. The developer wants Claude to remember them, and also wants to be the one who decides when a finished project's notes disappear.

The memory tool matches both wishes. It is used by including the `memory` tool in requests to the Claude Messages API (`/v1/messages`). Its storage is client-side, so the notes live on the planner's side and the developer controls their retention, including when to clear them.

Should the organization have a data arrangement with Anthropic, the tool stays available within it. The memory tool is eligible for legacy zero data retention (Legacy ZDR), for Enterprise Frontier Safeguards (EFS ZDR, in beta) and for HIPAA readiness.